**Scope of the telemetry destination actions (Claude Platform on AWS)**

The telemetry destination IAM actions on Claude Platform on AWS, such as `CreateAccountTelemetryDestination` and `ListAccountTelemetryDestinations`, are account-scoped, with two exceptions. Naming a workspace ARN (Amazon Resource Name) as the resource of an account-scoped action has no effect, so the policy statement uses `Resource: "*"`. The exceptions are `AddTelemetryDestinationWorkspace` and `RemoveTelemetryDestinationWorkspace`, which apply to the workspace named in the request route.